**Q: Every turn of one session keeps failing since it received a `system.message` event. I already reverted `system_message_supported` to `false` on our self-hosted Claude Managed Agents server. Why no recovery?**

That matches what happens when the inference provider refuses a message with the `system` role on the model. In that case, every later turn of a session that received the event fails, even after you set the field back to `false`.

`system_message_supported` belongs to a model's entry in `models.settings`, the file-only setting for changes to the server's model catalog. It says whether sessions on that model accept `system.message` events. Set it to `true` only after you confirm that your inference provider accepts a `system` role message on that specific model.